The default output format of the aia-generation skill, which handles AI impact assessments in Anthropic's ai-governance-legal plugin, is taken from an assessment the company wrote earlier. Four features of that older document are captured: how its headings are arranged, how deep the analysis goes, how risks are stated and how mitigation is described. Claude extracts these as a template during setup, following the cold-start-interview skill in the claude-for-legal repository.